**I was browsing anthropics/oncall-kit on GitHub and found INC-2014, where a merge queue froze for 25 minutes. Did that outage really happen at Anthropic?**

No. The file `test-fixtures/corpus/threads/INC-2014.md` in Anthropic's On-Call Kit repository (`anthropics/oncall-kit`) is a made-up incident thread, and its title line says so:

```
# INC-2014 — 2026-05-16 (FICTIONAL — test fixture)
```

A test fixture is sample data, so the thread records no real incident. In the invented story, an `mq-stall` alert fires at 22:40 on 2026-05-16, and Dan Kovac reports one pull request retrying a semantic conflict in a loop. Priya Shah says to evict the PR and cap retries at 3, and at +52m Dan reports the queue draining and the retry cap merged. All of those details belong to the fixture.